# Runbook: activating an S3 bucket in an AWS account with history

Use this runbook when you register and activate External Storage through the Admin API for a new Amazon S3 bucket, in an AWS account that another Anthropic organization may have used. External Storage is the customer-owned bucket for Enterprise Frontier Safeguards (EFS, in beta).

## Before sending requests

Setup requests return errors unless all of these hold:

- The organization has access to EFS.
- Each request includes the beta header.
- Any access token has the `org:admin` scope.

## After a failed activation

Read `error.details.failed_checks` and pick the matching branch.

### Branch 1: the first `message` starts with "Anthropic could not assume the verify role"

1. Inspect the IAM role names. Fixed names like `anthropic-efs-ingest` make a new bucket fail. In that case, delete this External Storage, register a new bucket name, and use Anthropic's setup file.
2. If the names aren't fixed, confirm that the setup came from that file.
3. See whether an AWS organization policy is blocking Anthropic.

### Branch 2: one object, with `check` set to `already_registered`

Part of this setup has been used by another Anthropic organization, or a different AWS account is using the bucket name. External Storage that belonged to a deleted organization can still count.

1. If another organization did use this AWS account, you don't need a new account. Make sure the setup file for this particular bucket was deployed, and activate again.
2. If that attempt fails the check, or no other organization has used the account, register a bucket under a new name, with a key and roles that are its own.
3. If the replacement bucket fails the same way, report it to your Anthropic account team.